# Troubleshooting Voyage AI model limits

These entries cover mismatches between what an application expects and what a Voyage AI by MongoDB embedding model supports. Context length is measured in tokens, and dimension is the number of values in a vector.

**A 20,000-token contract is too long for `voyage-law-2`.**
This model, optimized for legal retrieval and RAG (retrieval-augmented generation), has a 16,000-token context. That is half the 32,000 tokens of `voyage-finance-2`, the model for finance retrieval and RAG.

**A design calls for 512-dimension vectors from a domain model.**
Both `voyage-finance-2` and `voyage-law-2`, which are listed as previous generation, offer 1024 dimensions and nothing else. `voyage-multimodal-3` has the same restriction. That model, the predecessor of `voyage-multimodal-3.5`, embeds interleaved text and content-rich images such as slides, tables, figures and PDF screenshots through `multimodal_embed()`, with a 32,000-token context.

**Inputs totaling 90,000 tokens exceed the limit on `voyage-context-4` or `voyage-context-3`.**
These contextualized chunk embedding models list a 120,000-token context, but it applies when `enable_auto_chunking` is `true`. Otherwise the total across all inputs cannot go above 32,000 tokens.

**`voyage-4-nano` cannot be reached through the Atlas Embedding and Reranking API.**
The model is not available there. It is open-weight and licensed under Apache 2.0, so download it from Hugging Face and run it yourself.

**Vectors from `voyage-4-nano` are longer than expected.**
Its default is 2048 dimensions, whereas `voyage-4-large`, `voyage-4` and `voyage-4-lite` default to 1024. It also supports 256, 512 and 1024, and its context is 32,000 tokens.